**`A hook of the "<plugin>" plugin gave no usable answer` (Claude Desktop)**

`A hook of the "<plugin>" plugin gave no usable answer` is a message that Claude Desktop can show in an SSH session, with the plugin's name in place of `<plugin>`. To fix it, look at the hook's command and note which programs it calls, such as `python3` or `jq`. Install those programs on the remote machine, the one Desktop connects to over SSH, so that the hook can run.